Priya built a Model Context Protocol (MCP) server that reports sales figures. To show trends in a chat, she has been drawing crude bar graphs out of text characters, and her users keep asking for something they can interact with.

MCP Apps fits this. It is an MCP extension, an optional addition beyond the core protocol, that allows MCP servers to display interactive UI elements inline within conversations in conversational MCP clients. Charts, forms and video players are all examples, so Priya can present a real chart. MCP Apps lives in the `modelcontextprotocol/ext-apps` repository and is at the Stable stage, where behavior is fixed within a protocol revision. Full documentation is at `https://apps.extensions.modelcontextprotocol.io/api/documents/Quickstart.html`.